A law librarian at a firm that subscribes to Westlaw is asked whether the legal plugins the associates use can reach Westlaw research, and who looks after that piece.

Anthropic's Claude for Legal repository keeps partner-built plugins in a separate directory, `external_plugins/`, and those plugins are maintained by their vendors. One of them is `cocounsel-legal`, from Thomson Reuters. It provides Westlaw Deep Research via the CoCounsel Legal MCP, where MCP (Model Context Protocol) refers to the kind of connector that links Claude to an outside system.

```
external_plugins/         # partner-built plugins maintained by their vendors
  cocounsel-legal/        # Thomson Reuters — Westlaw Deep Research via the CoCounsel Legal MCP
```

The librarian can tell the associates that the plugin lives there, apart from the top-level practice-area plugins, and that Thomson Reuters maintains it as the vendor.